Priya inherited a large codebase from a contractor who left last month. She needs the part that retries failed payments, but she has no idea what the previous developer called it, and searching for "retry" and "payment" turns up dozens of unrelated hits. What she wants is to look for code by what it does rather than by the exact word someone typed.

KARP Inspector Lite addresses that kind of question. It is a plugin listed in the Claude marketplace, and it provides semantic codebase search for Claude Desktop. "Semantic" here means matching on meaning, so code can be found by its meaning and not only by keywords. The listing puts it this way: "Find code by meaning, not just keywords." Priya works in Claude Desktop, so she can add the plugin from its marketplace page with the "Add to Claude" button.